**Our audit mod writes to the debug log on each laptop, which is awkward to collect. Are we stuck with that?**

You aren't. A Claude Code policy mod (your organization's mod that records or refuses what other mods do) can send audit lines elsewhere by calling `$.http.fetch`, a mods API method, from its `tool.call` and `fs.write` hooks. Those hooks see each tool call and each `$.fs.write` call that another mod makes. A debug-log version of the first hook looks like this in JavaScript:

```javascript
on('tool.call', async ($, e, next) => {
  $.ui.log('audit tool.call ' + e.tool, { to: 'debug' })
  return next(e)
})
```

Make the `$.http.fetch` call at the point where the line is logged, do the same in the `fs.write` hook, and keep `return next(e)` so that the call proceeds unchanged.